"Mythos without Mythos access" is the phrase Chainguard uses on Claude Marketplace for one feature of its software supply chain security product. It means that a team does not need its own access to Mythos. Chainguard says such teams still get the benefit of Mythos vulnerability hunting on their own applications, with Mythos searching a live build for exploitable flaws through Chainguard's harness.